**`differentiation.json` block types are a content inventory**

`differentiation.json`, the baseline file of Anthropic's k12-lesson-differentiation skill, is rendered block by block on the Word path. On other paths, Claude Docs and Design pages are made from it. Its block types describe content rather than layout: `workspace` means "room to write here", `fill_table` means "students fill in a grid", and `fill_in` is "a blank in a sentence". On the canvas, Claude renders each block however serves the page, and it takes on the jobs the renderer would otherwise do by itself, such as sizing writing space and row heights.